**Q: Claude just replied to a message in our Slack channel, and nobody had tagged it. I thought bots like this only speak when you @ them. Bug?**

That's expected behavior. An @-mention gets a response from the Claude Slack app, but a mention isn't the only trigger: Claude may also respond to other messages when it judges that they warrant a reply. This applies only where it can read and post, meaning channels it has been added to and direct messages.